A plugin can contain no network client and no telemetry of its own while data still travels elsewhere: the AI host may handle inputs remotely, and optional tools that the user has authorized may pass queries or report parameters on to providers. That is the warning given in the Claude marketplace listing for LinkedIn Posts Skills - Automations.app, which the listing calls instruction-only.